**Reviewer's Checklist for ASM JSON from the instrument-data-to-allotrope Skill**

Allotrope Simple Model (ASM) JSON is what the instrument-data-to-allotrope skill, in the bio-research plugin of Anthropic's anthropics/knowledge-work-plugins repository, produces by default. The format carries a full semantic structure with ontology URIs, validates against Allotrope schemas, and is best suited to laboratory information management systems that expect ASM, to data lakes and to long-term archival. A review can proceed in three passes.

**Pass 1: Are derived values treated as calculated?** Compare the fields with the skill's list of common calculated fields.

| Instrument | Calculated, not raw |
|---|---|
| Cell counter | Viability %, dilution-adjusted cell density |
| Spectrophotometer | Concentration (from absorbance), 260/280 ratio |
| Plate reader | Concentrations from standard curve, %CV |
| Electrophoresis | DIN/RIN, region concentrations, average sizes |
| qPCR | Relative quantities, fold change |

**Pass 2: Were doubtful mappings confirmed?** A field may be hard to place as raw or calculated, or as a device setting or an environmental condition. The skill's instruction to Claude is to refer to `references/field_classification_guide.md` and to ask the user if the question is still open. Guessing is ruled out.

**Pass 3: Does the file pass the validator?** Running `python scripts/validate_asm.py output.json` answers these questions:
- Is the technique right (multi-analyte profiling versus plate reader, for example)?
- Are field names space-separated rather than hyphenated?
- Does calculated data trace back to its inputs through `data-source-aggregate-document`?
- Do measurements and calculated values each have a unique identifier?
- Is the required metadata present?
- Are the units and sample roles valid?